**Q: An Access Transparency event shows `msg_0ExampleExampleExample` and little else I recognize. How does that lead back to one of our API calls?**

That value is a Claude Messages API message ID. An `anthropic_access` event, the record of a view by an Anthropic employee, carries it in `resource_details.id`:

```json
"resource_details": { "type": "message", "id": "msg_0ExampleExampleExample" }
```

The Messages API returns the same `msg_...` value in the `id` field of every response body. Join the event's `resource_details.id` against your own logs, and the matching row is the request that was viewed. The join works only if your application already logs that response `id`. If it doesn't, you have nothing to match against, so add the logging before events arrive.